Body text at 14pt and captions at 10pt are the smallest sizes permitted in a newly created deck, even when text doesn't fit its box. Past that point the remedies are fewer words, a bigger container or an extra slide, and content must never be left cut off or spilling beyond its bounds. For edits to an existing presentation or template, the sizes already used there are the ones to follow. Anthropic sets out these limits for Claude in the `pptx` skill of its anthropics/skills repository.